An engineer deploys a warehouse agent written with the TypeScript Agent SDK. On his laptop, the `adjust_stock` tool asks for approval every time. On the server, where an `allowedTools` wildcard also covers it, the rule seems to have vanished. The server's setup points `pathToClaudeCodeExecutable` at a separately installed, older `claude` binary.

The rule lives in an `McpServerToolPolicy` list, the per-tool policies placed in an in-process MCP server's `tools` list. That list requires Agent SDK v0.3.301 or later and Claude Code v2.1.301 or later. An older Claude Code executable ignores it. In that case `always_ask` and `always_deny` aren't enforced, and each call goes through the permission flow.

To get the policy enforced, he points `pathToClaudeCodeExecutable` at Claude Code v2.1.301 or later. Having `always_deny` remove a tool from Claude's context requires v2.1.324 or later.